**Q: Am I right that Anthropic's idea is to let teams experiment with Claude Cowork first and only standardize afterwards?**

Yes. Anthropic's guide "Deploying Claude across your organization" names the pattern "bottom-up discovery, top-down scale." Teams experiment and find what works for their function, and then what works is provisioned org-wide through admin-managed plugin marketplaces. In the guide's example, the finance plugin that one team built becomes the plugin the whole finance organization runs, with version control and the ability to push improvements to everyone at once. The guide says that tribal knowledge gets encoded and reused this way rather than walking out the door when someone leaves, and over time is shared among teams.